Sometimes Anthropic can't run its check on a customer-owned bucket (External Storage, Enterprise Frontier Safeguards beta), and retrying a few minutes later is the response. The Admin API shows this as a 503 from activate, or on Amazon S3 also from attach. Other times Anthropic rejects the bucket's details at activation, and a 400 explains the fix in its `message`. The rejected detail is the region, project number, or bucket name for Google Cloud Storage, and the AWS account ID, bucket name, or region for Amazon S3. Both errors are recognizable by having no `error.details.error_code`.